Some people want Claude Code to leave their terminal title completely alone. Setting `terminalTitleFromRename` to `false` does not achieve that, because Claude Code then keeps showing the title it generates from the conversation in place of the session name. Ending title updates altogether requires a different control: give `CLAUDE_CODE_DISABLE_TERMINAL_TITLE` the value `1`.

```
CLAUDE_CODE_DISABLE_TERMINAL_TITLE=1
```